`sandbox.network.allowManagedDomainsOnly`, the managed Claude Code setting that locks the sandbox network allowlist, has further effects while it is `true`. Claude Code ignores some repository settings, and it ignores auto mode's per-command allowed domains. Only managed settings can then set a sandbox proxy port, such as `sandbox.network.httpProxyPort`. When the key is `false`, domains from other settings files can merge into the allowlist.